**Questions and answers: when the cause sits outside the deploy**

*Which symptoms does the On-Call Kit's deploy-rollout reference handle?*
The example triage reference in Anthropic's anthropics/oncall-kit repository, written around fictional incidents, lists five: a deploy stuck "in progress" well beyond its usual window; a regression in error rate or latency right after a rollout; deploy-notification silence, meaning a quiet feed while changes land or deploys that stopped with nobody told; config that "reverted itself" when a manual fix vanished within hours; and a rollout ramp that is fine at canary but not at full, or that stalls between steps.

*Errors rose after a deploy, but the diff looks unrelated. What else could it be?*
If a flag ramp advanced in the same window, the reference says the flag is the usual cause. The `flags` history for that window should be checked before the deploy is blamed, and the deploy and flag feeds should be read together.

*Deploys stopped everywhere, yet the deploy system is healthy. Where should the responder look?*
An org-wide policy or admission change in the window is the clue. Enforcement layers fail closed, so one of them is usually turning away what it previously accepted. The responder reads the admission log for the named policy and passes the exact rejection line to the policy's owner.

*A receiver returns 403 although the caller "has the right permissions". How can that happen?*
When the caller authenticates through a proxy or impersonation hop, the receiver usually sees the last hop's identity, not the originator's. The reference suggests asking "what principal actually arrives?" instead of "what did I configure?". The receiver's auth log shows the real identity, and the grant is fixed for that principal, limited to the one path it needs.